Money is running short for the solo developer of a grant-proposal editor on the Claude API. She has five candidate setups and seven bundles of speed changes, and what remains of her measuring budget can't run every bundle on every setup.

A measured latency search sets the order of cuts. Changes go first: she keeps those with the largest measured effects, plus any that moved the second wait, a wait other than the chosen metric that may carry a limit. If the plan is still too large, she cuts configurations, the settings of model, effort and thinking. There she keeps the best one for each of the two results that the search must deliver: the fastest at no more than today's cost per task, and the fastest within the cost limit. The money held back for the final re-run stays protected, and the plan is cut before it is.